The implementation table for MCP Enterprise-Managed Authorization records which products document support for issuing or accepting ID-JAGs (Identity Assertion JWT Authorization Grants). Athenz, Descope, Janssen Project, Okta, Ping Identity and ThunderID are documented for both roles. Auth0, AuthPlane, Keycloak, Scalekit, Stytch and WorkOS AuthKit are documented only for accepting. The table is not comprehensive, so an empty cell or a missing product does not mean that a role is unsupported.